**Paste-ready request for getting a PDF out of Claude in Python?**

Use the pre-built `pdf` Agent Skill through the Messages API. With `client` as your Python SDK client:

```python
response = client.messages.create(
    model="claude-opus-5-6",
    max_tokens=16000,
    container={
        "skills": [{"type": "anthropic", "skill_id": "pdf", "version": "latest"}]
    },
    messages=[{"role": "user", "content": "Generate a PDF invoice template"}],
    tools=[{"type": "code_execution_20260521", "name": "code_execution"}],
)
```

The `container` argument makes the latest version of Anthropic's PDF Skill available. The `tools` argument enables code execution, which Skills require, and the model has to support that tool. The PDF is saved as a file in the code execution container, so afterward you read its file ID from `response` and download it with the Files API.